**What do I actually gain from OpenTelemetry tracing on Claude requests?**

*My lead asked me to turn it on. Before I spend an afternoon on it, I want to know what we'd do with the data.*

OpenTelemetry traces from the Claude API and the Anthropic SDK serve four purposes. The first is debugging: you use them to investigate requests that failed or ran slowly. The second is monitoring token spend and latency. The third is building evals out of real traffic. Finally, each Claude request can appear inside your application's own traces, linked to the user or feature that sent it. If one feature of your product seems slow, for example, that link lets you look at the Claude requests that this feature made.